**Trying to work out where our Claude API money goes. One report shows tokens, but how do I tie them to spend?**

You need two reads from the Usage and Cost Analytics API, which reports an organization's Claude activity:

```
GET /v1/organizations/analytics/usage
GET /v1/organizations/analytics/cost
```

The first gives the token profile as counts. The second gives the spending profile, with amounts expressed in cents. Request both over an identical date range. If the token read covers one week and the cost read covers a different one, the figures describe different traffic and won't line up. Both endpoints require a Usage and Cost Analytics credential, which individual accounts do not have.